Jorge manages developer tooling at a media company that uses Linear, Warp and Railway. He wants to know whether these tools can charge Claude usage to the company's Anthropic account without anyone handing over a secret key.

All three appeared on Anthropic's list of platforms supporting linked billing on the Claude Platform when it launched in beta on November 17, 2026. Linked billing lets end customers pay for Claude API usage on a third-party platform by linking their organization. The platforms named at launch included Asana, ClickHouse, Factory, Gumloop, Harness, Higgsfield AI, Kilo Code, Linear, Major, Mintlify, Omni, OpenArt, Niteshift, Railway, Ramp, Runlayer, Tessera, Tines and Warp. Jorge can link his organization from any supported platform, and he can look on Claude Marketplace to find platforms that offer linked billing.